Upgrading from Claude Opus 5.5 to Claude Opus 5.6 narrows where a turn can be paused and continued with a resumption token. The older model is listed for this Messages API beta, Resumable Messages, on Microsoft Foundry (hosted on Azure), Claude Platform on AWS and both Bedrock offerings (outside AWS GovCloud, and through InvokeModel only on bedrock-runtime). Among those four, Claude Platform on AWS alone lists Claude Opus 5.6.